**`zoomSdk.config` capabilities for the Zoom Layers API**

`zoomSdk.config()` is the call in which a Zoom app declares its capabilities. The Layers API reference in the Zoom plugin of anthropics/knowledge-work-plugins gives fourteen required capabilities for a Layers app, passed together with `version: '0.16'`. They cover the running and rendering context, drawing and clearing, messages, invitations and events.

```javascript
await zoomSdk.config({
  capabilities: [
    'getRunningContext',
    'runRenderingContext', 'closeRenderingContext',
    'drawParticipant', 'clearParticipant',
    'drawImage', 'clearImage',
    'drawWebView', 'clearWebView',
    'postMessage', 'onMessage',
    'sendAppInvitationToAllParticipants',
    'onMyMediaChange',
    'onRenderedAppOpened'
  ],
  version: '0.16'
});
```